On Claude Models on Google Cloud (Anthropic managed), the workspace-level data residency settings can be viewed in part but not edited. Every workspace allows all inference geos (the geographies where model inference runs) and uses `"global"` as its default, and the Claude Console displays both as read-only. Workspace geo, which governs storage at rest, is not configurable either: it is `"us"`, and its field does not appear in the Console. US-only inference is requested by setting `inference_geo: "us"` on each request to a Claude 4.6 or later model.